Audience Awareness and Tone Spectrum are two of the seven areas in the Brand Voice Documentation Framework, part of the `brand-review` skill in Anthropic's Marketing plugin. Audience Awareness records who the brand is speaking to, both primary and secondary audiences, along with what they care about, their level of expertise and how they expect to be addressed. Tone Spectrum describes how the voice adapts across contexts while remaining recognizably the same brand.